**Thumbs up/down for artifact feedback in Claude**

The thumbs up/down functionality, available when chatting with Claude, is how you report issues or give feedback about artifacts made while file creation is on. Artifacts include HTML or React apps, markdown documents, mermaid diagrams and SVGs. Because Claude builds them in its computing environment when code execution and file creation is enabled, they may look slightly different, and problems you find can be reported this way.